# How to Register a Local Zoom App in Zoom Marketplace

The Zoom plugin is a Claude plugin for planning, building and debugging Zoom integrations. It lives under `partner-built/zoom-plugin` in Anthropic's knowledge-work-plugins GitHub repository, and its zoom-apps-sdk skill contains a Debugging Guide on local development setup, ngrok configuration and browser preview. The steps below follow that guide.

**1. Open a tunnel.** Zoom Apps need HTTPS, so local development requires ngrok, a tool that provides an HTTPS tunnel to your local server. After installing it from https://ngrok.com, run:

```bash
ngrok http 3000
```

Copy the resulting URL, which has the form `https://xxxxx.ngrok.io`.

**2. Fill in the Zoom App settings.** Sign in to Zoom Marketplace (marketplace.zoom.us), open your app and go to the Feature tab. Enter `https://xxxxx.ngrok.io` as the Home URL. The Share URL is optional and takes the same address.

**3. Set the OAuth redirect.** Still on the Feature tab, enter `https://xxxxx.ngrok.io/auth` as the Redirect URL for OAuth, and add `https://xxxxx.ngrok.io` to the allow list there.

**4. Complete the Domain Allow List.** This list, also on the Feature tab, takes the bare host `xxxxx.ngrok.io` without any protocol. Add `appssdk.zoom.us` if the app uses the CDN.

**5. Add the scope.** On the Scopes tab, add `zoomapp:inmeeting`, which is the minimum required scope for a Zoom App.